**My manager asked which parts of our async tools program we'd touch to adopt a Claude beta feature. We have Python and TypeScript versions. What do I tell her?**

Tell her it's the `create` call and the type names. Async tools on the Messages API depend on the `status` field of a `tool_result` and on the wait tool, and the beta types of both the Python and TypeScript SDKs include the two. The logic that starts slow work, holds `wait` calls and sends late results stays as it is. The request moves to `client.beta.messages.create` with the header of the beta feature you want, for example server-side `fallbacks`. Types get their beta names, such as `BetaMessageParam` in Python and `Anthropic.Beta.BetaMessageParam` in TypeScript. Async tools themselves need neither the beta call nor a header.